**I copied `COMPACT_AT_TOKENS = 2000` and now it summarizes constantly**

*Is 2000 the recommended threshold for background compaction on the Claude API?*

No. Anthropic's Python example sets it low on purpose so that a short conversation compacts. Set yours near your real input budget, leaving context room for turns that arrive while the summary is written. The example's trigger for this beta feature (header `compact-2026-09-04`) has three conditions:

```python
conversation_tokens = response.usage.input_tokens + response.usage.output_tokens
if (
    conversation_tokens > COMPACT_AT_TOKENS
    and turn < len(QUESTIONS)
    and pending is None
):
```

The token total must exceed the threshold, the current turn must not be the last of the scripted `QUESTIONS`, and no compaction request may be pending. Output tokens are included because the next request sends that reply back as part of the history.